**The effort setting and context gathering**

The effort setting, which can be chosen in Cowork, Chat and Claude Code, partly determines how readily Claude reaches for more context. At higher effort, Claude is more likely to search, read and check before answering. That usually means a better answer and a bigger context window. At lower effort, Claude is more likely to answer directly.